A competitive programmer wonders whether she could lengthen the timer in her script, or pile up many small attempts into one big score. Agent Battle, Anthropic's Minecraft workshop on Claude Managed Agents, allows neither. A run starts with:

```bash
python3 my_agent.py
```

If setup created `.venv/` (Homebrew or Debian Python), she first runs `source .venv/bin/activate` in any new terminal, or `python3` will not see the installed dependencies. Every run lasts 5 minutes and posts to the leaderboard. She may run as often as she likes, but runs do not sum, and only her best 5-minute run counts. Editing `my_agent.py` cannot change the clock, because the 5-minute cap and the start position are fixed by the bot and enforced by the leaderboard.